**Q: Our allowlist is empty, and we send Web Fetch through our own MCP server. So the allowlist is still a backstop if the server is too permissive, correct?**

No, there is no such backstop. In Claude Desktop on third-party (3P), once `replacesBuiltinTools` in the server's `managedMcpServers` entry routes Web Fetch through your tool, your server decides which hosts it reaches. That includes private addresses and redirect targets. Neither `allowedEgressHosts` nor the sandbox limits these fetches, even while the list is unset or empty.

The change is easy to overlook because Claude and users still see Web Fetch in the Claude and Code tabs. Your server makes the requests behind that tool, so host restrictions belong in the server. Approval settings such as a `WebFetch` entry in `builtinToolPolicy` continue to apply.